**Keeping the gateway on EKS acceptable to the `/login` check**

Claude Code's `/login` command rejects a Claude apps gateway host that resolves to any public address. An Application Load Balancer can be internal and still fail this private-network check, since a dual-stack one publishes AAAA records in the public range. On Amazon EKS, the AWS example avoids those records by limiting the load balancer to IPv4 through the Ingress that the AWS Load Balancer Controller manages. The annotation to add is `alb.ingress.kubernetes.io/ip-address-type: ipv4`.